The Dynatrace plugin is listed in the Claude marketplace on claude.com. It connects Claude Code to a user's Dynatrace environment. With that connection in place, the user can investigate production issues, review deployments and check for vulnerabilities, and the work draws on real data from the environment that is pulled directly into the Claude Code session.